# Handover memo: how our Java agent compacts its history

Welcome to the project. Our agent uses the tool runner in the Claude Java SDK, the helper that runs the tool-call loop, and it shrinks long sessions with on-demand compaction, a beta in which Claude summarizes the conversation on request.

We create the runner with the `compact-2026-09-04` beta because the runner won't add it. When our code wants a summary it calls `compactBeforeNextTurn()`. Nothing is interrupted: the turn in progress and its tool calls complete, then the runner sends the compaction request and swaps in the returned message as its history. TypeScript and PHP use the same method name; Python has `compact_before_next_turn()`, Ruby `compact_before_next_turn`, and C# and Go `CompactBeforeNextTurn()`.

The compaction request is assembled from the runner's own parameters, which has three consequences for anyone editing our configuration.

- **`contextManagement`** is left out of that request. If the field holds a compaction edit, though, the runner can't compact on demand, so keep to one kind of compaction per runner.
- **Output controls** that the API rejects on a summarization call (`stopSequences`, `outputConfig.format`, and a `toolChoice` of type `any` or `tool`) are omitted for that one request and sent again afterwards. Should one of them trigger a 400 on the compaction request, upgrade to the latest SDK version.
- **The task budget** is forwarded unchanged. Setting `outputConfig.taskBudget.remaining` therefore makes the compaction request fail with a 400, so we leave it unset. The field is `output_config.task_budget.remaining` in the API and `OutputConfig.TaskBudget.Remaining` in C# and Go.

Before changing models, call the Models API with the beta header and read `capabilities.compaction` to confirm support.